A student named Mei is following a blog tutorial on extending Claude Code. Its second step tells her to run `/plugin marketplace add anthropics/claude-code` before installing anything.

She should skip that step. It adds `claude-code-plugins`, the plugin marketplace (a catalog of plugins) in the `anthropics/claude-code` repository, and that marketplace is deprecated. To add a plugin now, Mei installs it from Anthropic's official marketplace by running this in her shell:

```
claude plugin install <plugin>@claude-plugins-official
```

For a plugin such as `code-review`, that becomes `claude plugin install code-review@claude-plugins-official`. Claude Code normally adds the official marketplace itself at the first interactive terminal session, unless a managed policy or the `CLAUDE_CODE_DISABLE_OFFICIAL_MARKETPLACE_AUTOINSTALL` variable blocks it.